`cache_control` with type `ephemeral` has two useful positions under threshold compaction, the Claude Messages API beta (`compact-2026-01-12`) that summarizes older context at a token trigger. At the end of the system prompt, it caches that prompt separately from the conversation. On the `compaction` block, which holds the summary inside the `assistant` message, it caches the summarized content:

```json
{
  "role": "assistant",
  "content": [
    {
      "type": "compaction",
      "content": "[summary text]",
      "cache_control": { "type": "ephemeral" }
    },
    { "type": "text", "text": "Based on our conversation..." }
  ]
}
```